`org:billing_attribution` has to be the only scope in its request. It is the deprecated scope for Linked billing, the Claude Platform beta that lets a product's customers pay for Claude usage through their own Claude organization. A pushed authorization request, in which the OAuth app asks for the scopes the customer will approve, fails with `invalid_scope` if it pairs this scope with `billing:attribution`. Pairing it with `offline_access` produces the same error.